AthenaHQ is a platform for Generative Engine Optimization (GEO) and Answer Engine Optimization (AEO). Its job is to measure how brands appear across AI answer engines and to help improve that appearance. AthenaHQ also has a plugin in the Claude marketplace, through which authorized users can analyze visibility and manage their AthenaHQ workspace from Claude.